For a Slack command that prints what code Claude can touch, a developer at a hotel-housekeeping app sketches a paging loop, two separate fetches and a sort function. None of the three is needed.

Get Bundle Repositories in the Claude Tag API (beta, available to Claude Enterprise organizations only) returns a Bundle's two lists in one response with no pagination: the write access list in `repositories` and the read-only list in `read_only_repositories`. Each arrives sorted by Unicode code point, ignoring case, so `acme/Billing` comes after `acme/admin`.

The command should treat the names as live values. Entries use the names GitHub has at the time of the request, so renaming a repository or a GitHub organization changes what the next read shows, even when nobody edited the Bundle.